**Stopping accidental bug reports and keeping an agent list user-only in Claude Code**

Pressing Enter repeatedly no longer sends a report or opens GitHub in Claude Code, because version 2.1.328 put a Yes or No question ahead of sending in the `/bug` command. A second command in that release began displaying its list only to the user, leaving Claude to list sessions on its own when it needs them. That command is `/list-agents`.